`agent_toolset_20260401` is the `type` of the toolset in the `tools` array of the example response for List Agent Versions, a beta Managed Agents endpoint of the Claude API. The toolset has `configs` and a `default_config`. The same agent version's `mcp_servers` entry has `name`, `type` and `url`.

```json
"tools": [{
  "configs": [],
  "default_config": {
    "enabled": true,
    "permission_policy": {"type": "always_ask"}
  },
  "type": "agent_toolset_20260401"
}],
"mcp_servers": [{
  "name": "example-mcp",
  "type": "url",
  "url": "https://example-server.modelcontextprotocol.io/sse"
}]
```